**`betas` in `anthropic_beta_bedrock_memories`**

`betas` is an optional argument of the `anthropic_beta_bedrock_memories` data source, which lists a memory store's memories in the Anthropic Terraform provider. Its type is a list of strings, and its values are sent in the `anthropic-beta` request header. They are added on top of two other sources of header values: `managed-agents-2026-04-01`, which is always sent, and the `betas` set on the provider itself.